Thank-you letters for a charity's donors are drafted by Claude and pasted into an email template. The developer passes the reply straight to a function that expects a string, and the TypeScript compiler refuses. Reaching for `response.content[0].text` brings a different error.

In the Claude API TypeScript SDK, `client.messages.create` returns an array of content blocks. `response.content` has the type `ContentBlock[]`, a discriminated union: several block shapes told apart by their `type` field. TypeScript allows `.text` only after the block has been narrowed, which is why the bare `content[0].text` fails to compile.

The letter is collected with a loop and a type check:

```typescript
let letter = "";
for (const block of response.content) {
  if (block.type === "text") {
    letter += block.text;
  }
}
```

Inside the `if`, the compiler knows that `block` is a text block. The resulting `letter` is the string that the email template wants.